**After Claude zooms in on part of a page, are its next click coordinates relative to the zoomed crop? I was about to write offset math.**

Skip the offset math. In Claude's browser use tool (`browser_toolset_20260801`), coordinates are always viewport pixels, meaning the pixel space of a full-viewport `screenshot`. The origin sits at the top left of the rendered page, and no desktop, window frame, or other surround is part of that space.

Calling `zoom` leaves this frame of reference as it was. The `region` that Claude passes to `zoom` is expressed in full-viewport pixels, and so is any coordinate Claude emits after it has received the zoomed image. Your executor should interpret a post-zoom click exactly as it would one issued after an ordinary screenshot.